Before handing a project to a new team, Hannah, an engineering manager at a game studio, wants to know which of the build and test bots in a Claude workspace hold administrative standing there. Knowing only that a bot is present would not settle it.

She needs no second lookup. The Claude API's List Service Account Workspace Members endpoint, `GET /v1/organizations/workspaces/{workspace_id}/service_accounts`, includes `workspace_role` in every entry, giving the service account's role in that workspace. One example value is `workspace_admin`, shown here with an entry trimmed to two fields:

```json
{
  "service_account_id": "service_account_id",
  "workspace_role": "workspace_admin"
}
```

Hannah reads `workspace_role` next to `service_account_id` for each item in `data`. The call takes an OAuth access token with the `org:admin` scope, not an Admin API key, and it leaves out archived service accounts and the implicit default-workspace membership.